**Building a support screen that shows every customer currently under an Anthropic restriction. Which Claude API call gives me that set?**

List your user profiles and apply the `enforcement_status[]` filter. User profiles, managed through the `/v1/user_profiles` endpoints, identify the end customers that your Claude API requests are made for. On October 21, 2026, Anthropic added this filter to the list operation as the way to find profiles that have an open restriction or ban.

The same update added the `enforcement_status` and `enforcement_actions` fields to profiles. Your screen can use the filter to narrow the list, then read those two fields to see whether Anthropic has restricted or banned each customer.